Meetings held on Zoom, Microsoft Teams, Google Meet and video conference platforms can be searched, retrieved and worked with in Claude without copying and pasting their content. The way to do this is to connect Read AI, the AI meeting notetaker and meeting intelligence platform that is offered through the Claude marketplace.